Claude for Outlook, the Claude add-in for Microsoft Outlook, does not support five kinds of account that people add to Outlook: Gmail, Yahoo, iCloud, IMAP, and POP. Microsoft states that Outlook on Windows does not support add-ins on these accounts. What Claude for Outlook requires is Exchange Online through Microsoft 365.